**Questions and answers: macro, FX and options in the LSEG plugin for Claude**

*What is the LSEG plugin?*
It is a plugin listed in the Claude plugin marketplace that lets financial professionals reach LSEG's market data and analytics directly from within Claude. With it, users can price bonds, analyze yield curves, evaluate FX (foreign exchange) carry trades, value options and build macro dashboards.

*Which workflow covers the macro dashboards?*
Macro & Rates Dashboard does. Four things are monitored: economic indicators, yield curve shapes, real rate decomposition and financial conditions.

*Is that dashboard tied to one country?*
No. The listing states that it applies to any major economy.

*How are carry trades evaluated?*
The FX Carry Trade workflow uses spot and forward curves to evaluate carry opportunities. It also maps carry-to-vol ratios, meaning carry relative to volatility, across tenors (times to maturity).

*Does FX Carry Trade look at risk?*
It assesses vol skew for risk signals.

*What handles option valuation?*
Option Volatility prices specific options with full Greeks, the standard measures of an option's sensitivities. The same workflow analyzes the vol surface, which is volatility laid out across strikes and expiries.

*How does Option Volatility find trade ideas?*
It compares implied volatility with realized volatility in order to identify trading opportunities.